**Q: How do I stop a Terraform update from overwriting a memory that has changed since I last read it? I'm using `anthropic_beta_memory` from Anthropic's provider.**

Set the optional `precondition` attribute. It states a condition that the memory must meet for the update to apply, and the condition it holds is an expected `content_sha256`, the SHA-256 digest of the stored text. When the condition fails, the request fails with HTTP status 409.

Leaving `precondition` out makes the update unconditional, so it applies whatever the memory store currently holds at that memory. A 409 on an update that carries a precondition is the status that the Anthropic Terraform provider documents for a memory that did not meet the condition.